Before approving a new service, Hye-jin, a network engineer at an airline, asks a simple question: when a developer types a request in Claude Code, what does the laptop connect to, and where does the thing behind it run?

For the example AWS architecture of Claude apps gateway, the path is short. Claude Code clients connect over HTTPS to an internal Application Load Balancer. That load balancer fronts the gateway container, which runs in private subnets as either an Amazon ECS service on AWS Fargate or an Amazon EKS Deployment. At deploy time, the gateway's image is pulled from an Amazon ECR repository.

Hye-jin can review those three parts, the load balancer, the compute, and the image repository, knowing that this layout is a working example to adapt rather than a supported production deployment.